# Is Update Plugin the right call? A decision guide

Claude Enterprise administrators managing Plugins through the Plugins API can use Update Plugin, `POST /v1/organizations/plugins/{plugin_id}`, to select the stored version that members are served. These questions show whether it fits the job.

**Who owns the Plugin?** If the organization owns it, continue. If a member owns it, this endpoint returns HTTP 403.

**Is the change about versions or about installation?** Update Plugin does not write installation settings. Those are written at `/v1/organizations/plugins/{plugin_id}/installation_settings/{target}`.

**Which outcome is wanted?** The body parameter `served_version_id` covers three goals:

| Goal | Version to pass |
|---|---|
| Back out a bad release | An earlier version |
| Release a version that was stored without being served | That later version |
| Hold members on what they have now | The version already served |

The endpoint selects among existing versions and never creates one.

**Should future API uploads keep changing what is served?** If so, think before calling. Every one of the three goals pins the served version, and after that, uploads made through the Plugins API are stored without changing what members receive. There is currently no way to unpin, through the API or in claude.ai. A team that rolls back once and later uploads a fix through the API would call Update Plugin again with the fix's version ID to serve it.

**Does the pin have to block every change?** It does not guarantee that. A version from claude.ai might still change what is served, even on a pinned Plugin.